Consider three sessions in a Claude Enterprise organization: Claude Code in a user's terminal, Cowork in an Anthropic-managed cloud environment, and Claude Tag on a self-hosted runner pool. The first ran on a user's machine, so the Compliance API returns it through the local session endpoints (`/v1/compliance/apps/sessions/local`). The second and third, like any session in the new projects experience regardless of where it runs, come through the remote session endpoints (`/v1/compliance/apps/sessions/remote`). Claude Tag and new projects coverage is in beta.